Spotting the one log message whose meaning differs from thousands of others is anomaly detection, and it requires a way to quantify how alike two texts are in meaning. The same need underlies search and recommendations. Representing each text numerically makes semantic similarity something that can be measured, and those numerical representations are called text embeddings. In an application built with Claude, an outside vendor supplies them, with Voyage AI by MongoDB being one option.